No data duplication or movement is involved when an AI agent queries a lakehouse through Dremio, the company says, because each query is executed directly on the data that sits there. Iceberg, Parquet and Delta are the names given for that lakehouse data. The claim describes queries made through Dremio's Model Context Protocol (MCP) server and appears in the Claude marketplace listing for Dremio Cloud.